**Groups load, but their members don't**

If a Compliance Access Key can fetch the group list from the Claude Compliance API but cannot fetch the members of those groups, check its scopes. Group records and member records are authorized separately, so a key can be valid for the first and not the second. Listing or retrieving groups depends on `read:compliance_org_data`. The members endpoint, `GET /v1/compliance/groups/{group_id}/members`, depends on `read:compliance_user_data`, and an end-to-end walk needs a key that carries the pair.